Tools that a user turned off or blocked for a managed MCP server in Claude Desktop on 3P can become available to Claude again if an administrator edits the server's entry too early. Two waits prevent this. Every user must first open Claude Desktop 20.24353.0 or later once. If a new `url` is also planned, every user must open the app with the first change before the second one is made. Both waits apply when changing the entry's `name` itself.